**What an `allowed_domains` or `blocked_domains` entry matches**

An entry in `allowed_domains` or `blocked_domains`, the web tool host lists of Claude Managed Agents (beta header `managed-agents-2026-04-01`), matches the named host and all of its subdomains. Case is ignored when hostnames are compared. `example.com` therefore covers `docs.example.com`. Coverage does not extend upward or sideways: `docs.example.com` covers neither `example.com` nor `api.example.com`. A leading `www.` gets no special handling, so `www.example.com` leaves `example.com` uncovered. List the bare domain to include both.